**Briefing: lease-based checks in CREparser Deal Review**

Several features of CREparser Deal Review, a commercial real estate connector available in the Claude marketplace, use the lease as their reference point.

Three document types are checked directly against the leases they depend on. These are estoppel certificates, CAM (common area maintenance) reconciliations and tenant ledgers. In each case the connector compares the dependent document with the lease behind it.

A second feature works at a wider scale. In a consent sweep, the connector goes across a whole portfolio of leases and picks out those that require the landlord's consent for a particular kind of event. The events named in its listing are an asset sale, a merger and a change of control.

The connector has three tools with the lease prefix: `lease_save_template`, `lease_show_abstract` and `lease_validate_abstract`. Loan agreements have a parallel pair, `loan_show_abstract` and `loan_validate_abstract`. An abstract, in this setting, is a summary of a document's key terms.

Results can be traced to their origin. The marketplace listing states that "Every figure links to the highlighted passage or spreadsheet cells it came from," so a reviewer looking at a figure taken from a lease can follow the link to the highlighted passage in that lease.